The EU DSA is listed under platform and intermediary liability in the claude-for-legal product-legal currency watch, a plugin file last verified on 2026-05-10, which describes its enforcement as ramping up. The file cites three developments: the €120M fine against X in December 2025, a formal investigation of Snapchat in March 2026, and preliminary findings on TikTok and adult platforms in April 2026. It adds that if a product serves EU users, DSA obligations are actively enforced.